**"Can view" and "Can edit" in shared Claude projects**

*If I give someone view access to my project, can they still ask Claude things in it? I want a teammate to use it without changing my instructions.*

They can. Shared classic projects on Claude Team and Enterprise plans offer two permission levels, and "Can view" matches what you want. A member at that level sees the project's contents, knowledge, and instructions and can chat within the project, but can't edit it.

"Can edit" reaches further than changing content. Those members can modify the instructions and knowledge, add or remove members, update member settings, and actively contribute to the project. Granting it means that person can also change who else is in the project.